**Q: Isn't the best way to start just to paste my work into Claude and see what happens? Why would a course need a planning stage?**

The Claude Academy course AI Fluency for Scientists (beta) teaches the opposite order. Its part called "Lay the groundwork" says that before you give an AI your work, you should develop a plan covering two things: how you will collaborate with the AI, and what data you feel comfortable sharing with it. Planning comes first and handing over work comes after. When you finish "Lay the groundwork", you have an understanding of different approaches to collaborating with AI, along with rules for what you want to share.